A contractor named Idris likes a proposed fix but wants to tidy a variable name, so he is about to commit straight to the branch the reviewer pushed.

He should commit elsewhere. The pull request review crew, Anthropic's `pr-review-crew` quickstart, keeps its fixes on a branch named `review-crew/pr-N` and rewrites that branch on each run.

Idris may also find that the crew's stacked pull request, the one that offers those fixes, has been closed without anyone on the team touching it. The crew closes its own stacked pull request in two cases: when a later push has its fixes offered as suggested changes, and when no fix remains. It leaves a comment on the pull request saying why.